A backend developer is moving a support-ticket triage tool to the Claude Agent SDK. The agent resends the same long instructions and project context at every step, so he has set aside an afternoon to work out how to stop paying full price for repeated text.

He can skip that work. The Agent SDK applies prompt caching automatically: repeated content is written to a cache and later read back at a reduced rate, with no caching configuration from the developer.

To confirm it is working, he can look at the usage object, in TypeScript or Python. `cache_creation_input_tokens` counts tokens written to new cache entries, which are charged above the standard input rate, and `cache_read_input_tokens` counts tokens served from existing entries. If his sessions are spaced far apart, he can optionally request a longer cache lifetime with `ENABLE_PROMPT_CACHING_1H`.